Versions of Anthropic's Enterprise Frontier Safeguards (EFS) eligibility list are each downloaded once, and the platform stores each version's ID. Onboarding calls for the newest version. A platform gets access to the list after it is approved and has accepted the EFS terms. The list is confidential under the platform's Agreement with Anthropic, which limits its use to checking eligibility and its circulation to the people inside the organization who need to see it for that work.